Claude Opus 5, like Claude Opus 4.8 and Claude Opus 4.7, cost between $8 and $15 USD per task on Terminal-Bench 3 in Anthropic's August 2026 runs on Claude Managed Agents at `high` effort. The amount is what a customer would be billed at list prices. Anthropic re-priced each request from the runs' usage records, applying the 5-minute prompt cache lifetime. Claude Opus 4.7 reached its output cap, the limit on output tokens, and ended there in 11 of 148 attempts.